`GET /v1/compliance/organizations/{organization_id}/settings` is the Compliance API endpoint that Anthropic calls "Get effective organization settings". It returns the settings currently in force for the given organization, meaning the enforced state once all policies have been applied. That state can differ from what an administrator has configured in the admin console. The response also leaves out one layer of restriction: limits that come from a member's role are not reflected in it.

```
GET /v1/compliance/organizations/{organization_id}/settings
```